An organization using a third-party app that runs Claude can see two separate charges: the app's own subscription, if it has one, which the app bills, and the Claude usage, which Anthropic bills. Anthropic bills that usage when the Claude Console organization is connected through linked billing, a beta feature. The usage goes against the prepaid balance of purchased credit or, for organizations billed monthly, the invoice. Billing corrections from Anthropic and credits written into the organization's agreement can cover it too, though some promotional credits can't.